A weekend tinkerer has two questions about the gadget on her shelf. She wants to see where its animated picture gets drawn, and where it remembers which animal she picked. The gadget runs the example desk pet firmware from Anthropic's claude-desktop-buddy repository, written for ESP32.

Each question points to one file. `src/character.cpp` decodes and renders GIFs, which matter when a custom character pack replaces the ASCII pet. `src/stats.h` holds the stats, settings, owner and species choice, all backed by NVS, the device storage to which the firmware persists them.

```
  character.cpp  — GIF decode + render
  stats.h        — NVS-backed stats, settings, owner, species choice
```

When she cycles through the eighteen ASCII pets with Menu → "next pet", her choice persists to NVS, so `stats.h` is the file to read for that. For anything about how a GIF appears on screen, she starts in `character.cpp`.